Between something a user does in Zoom chat and the bot's reply lie two intermediate stages: a webhook and a processing step. The whole sequence therefore has four stages, beginning with the user's action and ending with the response. In the Zoom plugin's `build-zoom-team-chat-app` skill, this flow is written `User Action → Webhook → Process → Response` and carries the name Chatbot Lifecycle.